**The `settings` body parameter**

`settings` is the body parameter of `POST /v1/organizations/claude_code/managed_settings/rbac_group_default` in the Claude Code Managed Settings API (beta, Claude Enterprise organizations only). It holds the whole settings document, a JSON object of Claude Code managed settings, and that object replaces any document already stored. The parameter also accepts `null`, which clears the default settings.

```json
{
  "settings": {
    "permissions": {
      "deny": ["Read(./.env)"]
    }
  }
}
```